Priya maintains a nightly job that lists a Model Context Protocol (MCP) server's tools from inside a container. She expects Docker to mark the container as sick, because nothing in that job serves a web page, and she is about to write her own replacement check.

She doesn't need one. The MCP Inspector's Docker image, `ghcr.io/modelcontextprotocol/inspector`, ships a `HEALTHCHECK` that accounts for this case. In web mode, it probes the web UI at the address that `HOST` binds, and it switches to `https` when `INSPECTOR_TLS_KEY_PATH` and `INSPECTOR_TLS_CERT_PATH` are set. The `--cli` (command-line) and `--tui` (terminal interface) modes have no web server, so the probe recognizes them from the container's arguments and reports healthy while they run. Priya's `--cli` container therefore shows as healthy for the duration of the job.